**Briefing: review and approval points in Workflow Builder for GoHighLevel**

Workflow Builder for GoHighLevel is a Claude marketplace plugin that can create, edit and launch GoHighLevel workflows. Its listing places a review or approval step in each of those three actions.

**General rule.** In the listing's words, "New workflows are saved as drafts and go live only after your separate yes."

**Creating.** The `design-automation` skill starts from a plain description and produces a complete workflow, including the trigger, waits, conditions and ready message texts. The skill checks the result, and the workflow is saved as a draft after approval. Approving a design therefore yields a draft, not a live workflow.

**Editing.** For a workflow that already exists, `change-automation` shows the old version and the new version before anything is saved. The edits it handles include a message text, a wait, a condition, sending hours, and a step to add or remove.

**Launching or stopping.** The `publish-automation` skill puts a workflow live or takes it off. It does so after a last check and a separate yes from the user. Requests that call for it include publish, activate, turn on, launch, go live and pause.

For a brand-new workflow, these descriptions add up to two distinct confirmations. One approval saves the draft through `design-automation`, and a separate yes makes it live through `publish-automation`.